A test that asserts a particular agent or tool was called will fail as soon as that agent is merged or folded away, even if the user's request was handled correctly. To stay valid across redesigns, an eval should look at results: the changes made in the systems and the message the user received. This is the grading rule that the Baseline step of Anthropic's single-agent-loop-kit sets for its shared end-to-end eval.